On a library's touchscreen catalog, which runs as a web page, the "Continue with Claude" button is too small for patrons to tap comfortably. The developer edited the `0.875rem` inside the button's `font` declaration and is considering hand-tuning the padding and logo too.

She edited the wrong line. The Claude button for Claude Platform OAuth (beta) is resized by changing only the `font-size` line in its CSS, which defaults to `0.875rem`. The size inside `font` stays untouched. This excerpt of the `.claude-button` rule shows both:

```css
min-height: calc(40em / 14);
font: 500 0.875rem/1.4286 ui-sans-serif, system-ui, -apple-system, "Segoe UI",
  Roboto, "Helvetica Neue", Arial, sans-serif;
font-size: 0.875rem;
```

Scalable dimensions follow the pattern `calc(Nem / 14)`, where N is the pixel size when the text is 14 pixels. She restores the `font` line and raises `font-size`, and the height, padding and logo grow with it.